**Q: After I set up our LLM gateway, Claude Code starts with a warning about an auth conflict and lists two sources. Which one is it using, and how do I fix that?**

The warning itself contains the fix. When Claude Code shows an auth-conflict warning at startup that names two credential sources, decide which credential you want and follow the step that the warning lists for it. For work through your organization's gateway, that would be the gateway credential. To answer the first half of your question, run `/status` in the session, which shows the credential source that is currently active.